`memories.create` is the path-addressed write on a Claude Managed Agents memory store (public beta): the store ID comes first, then `path` and `content`, and a new memory (one text file) is created at that path. An occupied path produces a `409` with `memory_path_conflict_error`, and the error includes `conflicting_memory_id`. Credentials, API keys and tokens must never be stored in a memory. A Python SDK example:

```python
mem = client.beta.memory_stores.memories.create(
    store.id,
    path="/preferences/formatting.md",
    content="Always use tabs, not spaces.",
)
```